**Decision guide: Claude API, Claude Agent SDK or Claude Managed Agents**

These three ways of building an agent on Claude differ in who owns the harness, meaning the loop and supporting machinery that turn a model into an agent.

**Does the agent require full customization?** Anthropic's Applied AI team says building directly on the Claude API makes sense in that case. You write the cycle of asking the model, running the tool, returning the result and repeating, and you build and deploy scaffolding that may need tuning as models evolve. For workloads that are more predictable and less complex, the team says this optimization became tedious.

**Do you want a ready harness rather than a homegrown loop?** The Claude Agent SDK lets you build on the same machinery that runs Claude Code. Anthropic credits it with making agents practical for many teams, since it arrived tuned for Claude, carried infrastructure primitives and improved along with Claude Code. It supplies many production elements too: a real filesystem for the agent, session state kept locally or on external storage, and OpenTelemetry export into the monitoring stack you already run.

**Do you want Anthropic to run the agent?** With Claude Managed Agents you define three things: the task, the tools and the guardrails. Anthropic hosts the agent on its infrastructure and manages the loop underneath, including the execution environment for tool calls, failure recovery and multi-agent orchestration.

**Does your harness differentiate your product?** The Applied AI team argues that for most organizations it does not. A harness must be tuned to particular model behaviors, and compaction, tool execution and caching work differently on Claude than on other models. In Managed Agents the harness changes with the model, leaving context management and domain expertise as the team's focus.